**Q: Claude Code was following my pull request on bitbucket.org, and then it told me "Watch its comments yourself". I thought the whole point was that I wouldn't have to! Can I get it reading comments again?**

Try starting the watch again. A watch is Claude's ongoing work on a pull request, and `Watch its comments yourself` means that Claude can't see the comments. Type `/steward` again in a terminal, and include any arguments that you gave the command earlier.

On bitbucket.org, one cause is a token that lacks a scope. If Claude Code asks you for a token when you retype `/steward`, paste a new one. A missing scope isn't the only possible cause, so you may not be asked for a token.